**Troubleshooting: a Claude PDF request has to move to another cloud platform**

**Situation.** An application on the Claude API sends PDFs by reference. It uploads each file through the Files API and passes the ID in a `document` block, shown here in Python:

```python
{"type": "document", "source": {"type": "file", "file_id": file_upload.id}}
```

The team now wants the same feature on Amazon Bedrock, Google Cloud or Microsoft Foundry, and the reference form may not be supported there.

**Rule out the model.** PDF support exists on every Claude model and is always on in the Messages API and Managed Agents. Look at the platform's source rules instead.

**Amazon Bedrock.** PDFs are available to all models through both the Messages API and Managed Agents, limited to base64 sources. A `file_id` source does not qualify.

**Amazon Bedrock (bedrock-runtime) and Claude Models on Google Cloud (Google managed).** These offer PDF support for all models through the Messages API, again with base64 as the sole source type.

**Microsoft Foundry.** The Messages API handles PDFs for all models. Here `file_id` can work, provided the deployment is Hosted on Anthropic, so check the deployment type.

**Fix.** Where only base64 is supported, encode the file and place it in the request ahead of the question:

```python
import base64

with open("document.pdf", "rb") as f:
    pdf_data = base64.standard_b64encode(f.read()).decode("utf-8")

content = [
    {
        "type": "document",
        "source": {"type": "base64", "media_type": "application/pdf", "data": pdf_data},
    },
    {"type": "text", "text": "What are the key findings in this document?"},
]
```

Use `content` as the content of the user message. On Microsoft Foundry, the requirement for a Hosted on Anthropic deployment is attached to `file_id` sources.